The Claude Console's Programs page (https://platform.claude.com/settings/programs) is where the terms for Enterprise Frontier Safeguards (EFS), Anthropic's beta Zero Data Retention offering, are accepted. An Organization Admin does this after Anthropic confirms that the organization is eligible. When **Enterprise Frontier Safeguards** doesn't appear on the page, the organization applies for it first. Amazon Bedrock and Claude Models on Google Cloud (Google managed) have their own access routes.